Claude artifacts, the outputs such as docs, decks, designs and dashboards that Claude builds alongside a conversation, offer different actions by platform. Editing an artifact directly, commenting on it and changing its sharing happen on desktop or web. On mobile, a user can ask for an artifact in any conversation and open it full screen in the Artifacts tab. Adjusting who can see a deck, for example, means moving to desktop or web.